**From a Python dictionary to an XML example**

Example values for a prompt template's variables can be kept in a dictionary and converted to XML for use in a prompt to Claude. The dictionary `{'animal': 'cat', 'topic': 'movement patterns'}` becomes:

```
<example>
<variables>
<animal>
cat
</animal>
<topic>
movement patterns
</topic>
</variables>
</example>
```

The conversion is performed by `construct_example_block(variable_dict)`, which Anthropic defines in its synthetic test data notebook in the Claude Cookbook, dated August 16, 2024.